An organization that expects to spend $800 USD on the Claude API in a calendar month would exceed the $500 USD allowed on the Start usage tier, but would fit within the $1,000 USD allowed on Build. Spending beyond that, up to $200,000 USD, corresponds to the Scale tier. Each of these per-tier ceilings on calendar-month API cost is called a monthly spend cap.